Each answer from a bulk grading-feedback job at a coding bootcamp passes through one Java method that stores it against a student's submission. When the job adopts a beta feature, that method's signature still names the old per-answer type.

In Claude's Message Batches API, where Messages API requests run asynchronously, every request yields its own result. The non-beta code in the Claude Java SDK reads them like this:

```java
StreamResponse<MessageBatchIndividualResponse> results =
    client.messages().batches().resultsStreaming(batch.id());
```

A batch needing a beta feature goes through `client.beta().messages().batches()`, and there the result classes carry a `Beta` prefix. The per-request class is `BetaMessageBatchIndividualResponse`, the counterpart of `MessageBatchIndividualResponse`, so the storing method and any type parameter should name it. Results arrive in any order, so the method matches feedback to a submission by `customId()` and never by position.